**What a Claude Office add-in export contains**

An export of Claude Office add-in data, made with the export scripts of Anthropic's `claude-for-msft-365-install` plugin, holds more than conversation text. It also contains sign-in credentials and connector tokens. For that reason the plugin's README says to "treat the output folder as a secret." The output folder is the one that the user names when running the export.